**Restore your Argo CD settings** is the fifth and last cleanup step when correcting a Claude Enterprise MCP tunnel domain or ID on an install deployed with Argo CD. It undoes two changes made at the start, when you turned off automated sync, recorded `setup.skip`, and set it to `false`. In this step you return `setup.skip` to the recorded value and turn automated sync back on.